**I added an MCP server to Claude Code yesterday and it worked fine. Today I opened a different repo and the tools are gone. Did I break something?**

Nothing is broken. That's how `claude mcp add`, the command that adds an MCP server to Claude Code, behaves by default. With no `--scope` option it uses local scope, which saves the server for you alone and for the project you were in when you ran the command. In your other projects Claude doesn't have that server's tools, and a teammate who clones the same repository doesn't get them either. To have the tools in every project you open, add the server with `--scope user`. To give them to everyone who clones the repository, use `--scope project`.